**Project value or chat value: where does a cost land?**

Location settles the question. When a member works in a claude.ai project, the usage is credited to whatever value that project has for the tag, for example its `cost_code`. When the member works in a chat or session that belongs to no project, the credit goes to the value on that chat or session. This is how Usage and Cost Analytics API reports with chat and session tags behave; they are in beta for eligible Claude Enterprise organizations.